A software architect at a real estate company has three projects on her desk: pulling details from listings into a database, letting several agents pass work to one another, and a property search with many fields. She wants to know which of them would gain from locking down the format of model replies.

All three match the use cases that Anthropic names for structured outputs, the Claude Developer Platform feature that conforms responses to a developer's JSON schemas or tool definitions. Anthropic lists them as places where accuracy is critical:

- Data extraction, when downstream systems rely on error-free, consistent formats.
- Multi-agent architectures, where consistent communication between agents is critical for a performant, stable experience.
- Complex search tools, where multiple search fields must be filled in accurately and conform to specific patterns.

The list comes from Anthropic's announcement of November 14, 2025.